A marketing coordinator receives a campaign figure from an AI assistant, followed by a note asking her to confirm that the underlying tables and logic are right. She has never seen those tables and has no way to judge.

Anthropic's June 3, 2026 article on self-service data analytics with Claude explains why such a check can't be relied on. In agentic analytics, the end user of a data model is no longer a data expert such as a data scientist. It is instead agents acting on behalf of users with varying degrees of data expertise or understanding of the infrastructure. The consequence, the authors say, is that results can't require the user to validate their underlying correctness, because the end user doesn't know. They treat strong data foundations as the most important aspect of making agents accurate.